`name`, `description` and `input_schema` are the three fields that every user-defined tool in the Claude API requires. The `name` identifies the tool, the `description` is the text Claude reads to decide when to use it, and `input_schema` is a JSON Schema that describes the inputs the tool accepts. A small definition with all three fields looks like this:

```json
{
  "name": "search_database",
  "description": "Search the product database by keyword",
  "input_schema": {
    "type": "object",
    "properties": {
      "query": {"type": "string", "description": "Keyword to search for"}
    },
    "required": ["query"]
  }
}
```